The build for a crossword-setting utility breaks after a contributor pastes in a tool class whose name starts with `Beta` and ends in `20260301`. The file imports only `Anthropic.Models.Messages` and calls `client.Messages.Create`.

That class is `BetaAdvisorTool20260301`, the key type for the advisor tool in the Claude API C# SDK. The advisor tool is a beta feature, so it belongs on the `client.Beta.Messages.*` path with types from `Anthropic.Models.Beta.Messages`. The repair moves the whole request there:

```csharp
using Anthropic.Models.Beta.Messages;

var response = await client.Beta.Messages.Create(new MessageCreateParams
{
    Model = "claude-opus-5-6",
    MaxTokens = 4096,
    Betas = ["<beta-flag>"],
    Messages = [ new BetaUserMessageParam { Content = "..." } ],
    Tools = new BetaToolUnion[] { new BetaAdvisorTool20260301 { ... } },
});
```

`"<beta-flag>"` is a placeholder for the feature's `anthropic-beta` header value. `MessageCreateParams` exists in both namespaces, and this call needs the beta one.